**Traffic from a workstation to a connector endpoint**

A network team reviewing Claude for Government may see a user's workstation contacting Microsoft 365, or a server that an administrator registered, with the requests passing through the system proxy when one is set. That traffic is connector traffic from Claude Desktop. The desktop application makes these calls straight from the device and outside the sandbox virtual machine, and the behavior is the same for the built-in Microsoft 365 connector and for administrator-added connectors.